**Q: New to this. I submitted my PDFs with `client.messages.batches.create` in Python and printed the return value, expecting Claude's summaries. Did I do something wrong?**

Printing the return value was simply too early a place to look. The Message Batches API, which processes many PDFs in one request, works asynchronously. Calling `client.messages.batches.create` in the Python SDK creates the batch, and the PDF requests inside it are processed after that.

Structure your program around that timing. First submit the batch, then check its progress, and retrieve the results once processing ends. Code that treats the creation call as though it delivered Claude's finished analysis of each document needs that separate progress check and retrieval step added.